"Which headers do I have to add by hand?" asks a PHP developer at a florist delivery network. His code registered the company's Amazon S3 bucket with Anthropic without any header work, and he assumes that linking the bucket to a workspace is equally automatic.

It isn't. For customer-owned storage in Enterprise Frontier Safeguards (EFS, in beta), the Anthropic SDKs always send your credential and the `anthropic-version` header. They add `anthropic-beta: efs-2026-10-01` only on External Storage requests, where an External Storage is Anthropic's record of your bucket. Registration is one of those, which explains why it needed nothing extra.

Attaching and detaching are workspace requests that set `inference_data_privacy`, and the SDK omits the beta header on them. He must pass `efs-2026-10-01` to the SDK himself on those Admin API calls. The Java, Ruby and Rust SDKs behave the same way.